**`managed-mcp.json` and Claude Code server-managed settings**

A `managed-mcp.json` file can't be distributed through Claude Code server-managed settings, the configuration that Team and Enterprise organizations deliver from Anthropic's servers. For MCP server policy, an admin puts the `allowedMcpServers` and `deniedMcpServers` keys in server-managed settings instead. The file can still be used alongside them: Claude Code reads a `managed-mcp.json` deployed at its system path separately from the managed settings tier. As a result, a file deployed there continues to apply while server-managed settings are in effect.